Mireille manages a property rental office. Her contractor is connecting an agent to a server of booking tools, and she asks what options exist for controlling how those tool calls get approved.

In the beta Claude Managed Agents API, the field is `permission_policy`, the permission policy for tool execution. For an MCP tool, meaning a tool from an MCP server, it takes one of three types:

- `BetaManagedAgentsAlwaysAllowPolicy`
- `BetaManagedAgentsAlwaysAskPolicy`
- `BetaManagedAgentsAutoPolicy`

The contractor can set it at two levels. `BetaManagedAgentsMCPToolsetDefaultConfigParams` holds the default permission policy for tools from the server, and `BetaManagedAgentsMCPToolConfigParams` holds the policy for one tool, overriding the `default_config` setting. The field is optional and nullable in both. The resolved `BetaManagedAgentsMCPToolConfig` reports one of the same three types.